At a consulting firm, one script refreshes a dashboard of employees' Claude spending caps while another approves requests for more usage. Each seems modest alone, yet when both run on Monday morning, calls start failing with 429 Too Many Requests. Diego, who maintains them, assumed every endpoint had its own allowance.

They don't. In the Claude Enterprise Admin API, which is in public beta for Enterprise plans with usage credits enabled, all eight spend limit and spend limit increase request endpoints share a single limit of 60 requests per minute. The limit is per organization, so both scripts draw on the same 60, and requests over it return 429.

Diego should count calls across both scripts together and pace or stagger them so the combined total stays within 60 per minute.